Every missing file in a ski-rental shop's assistant produces the same reply from its handler: "not found." The developer wants to match the recommended wording for the Claude API's memory tool, which the assistant uses with `claude-sonnet-5-6` to keep notes under `/memories`. There is no single message, because each command has its own:

| Command | Message for a missing path |
|---|---|
| `view` | `The path {path} does not exist. Please provide a valid path.` |
| `str_replace` | `Error: The path {path} does not exist. Please provide a valid path.` |
| `insert`, `delete` | `Error: The path {path} does not exist` |
| `rename` | `Error: The path {old_path} does not exist` |

Only `view` lacks the "Error:" prefix, and `rename` names the source path. Put the message in the `tool_result` block's `content` and set `is_error` to `true`. These strings are recommendations: Claude reads whatever text the result holds, so an application may use different wording if it needs to.